Gareth, a data analyst, trusts usage trends above everything else. While trying the Account Intelligence breakout in Anthropic's `anthropics/agent-sdk-workshop` repository, he cannot see why a mock customer with usage up 40% quarter over quarter should count as a renewal risk.

The answer is in the breakout's mock sales playbooks. The `kb-churn-signals` playbook lists "executive sponsor departure" as the number one leading indicator of churn, regardless of usage metrics. Its reasoning is that usage is a lagging indicator, one that shows trouble late, while losing a champion is a leading one that warns early. The customer Gareth is looking at, A-2201 (Pelledryn Data Sciences), had its executive sponsor announce three weeks ago that they are leaving. A good briefing from the exercise's pre-renewal agent finds that note in the interaction history, cross-references `kb-churn-signals`, and flags the risk.